**`GatewayTimeoutException` and `GatewayTimeoutError`**

`GatewayTimeoutException` (Java and PHP SDKs) and `GatewayTimeoutError` (Ruby SDK) correspond to a 504 from the Claude API. The other 5xx status with a dedicated class is 529, handled by `OverloadedException` or `OverloadedError`. `InternalServerException` in Java and PHP, or `InternalServerError` in Ruby, covers all 5xx responses, 500, 504 and 529 among them, so it goes last:

```java
try {
    // Claude API call
} catch (GatewayTimeoutException e) {
    // 504
} catch (OverloadedException e) {
    // 529
} catch (InternalServerException e) {
    // remaining 5xx
}
```